A live breakdown diagnosis is poorly served by data that is only as recent as the last exported file, while the `daily-production-report` and `quote-build` skills can work with it. This difference is why Claude is instructed to name the skills that degrade, and to state how much they degrade, when a plant system is reached through scheduled exports. The instruction comes from the `custom-connector` skill in the Claude for Manufacturing plugin. It describes the cost of Tier 7 of the access ladder, the scheduled export contract, where the export cadence limits freshness.